**`--output` and `--load-workers` are CLI-only in MCP Inspector load testing**

`--output` and `--load-workers` are two MCP Inspector load-testing options that are available in the CLI only. `--output` is for saving every call of a run, and `--load-workers` is for multiple generator processes. Load testing has three front ends, the web client, the CLI and mcpdo, so a run that needs either flag has to be started from the CLI with `--method tools/call --load`.